"A stronger model will surely understand the weaker one's notes," says a pull request for a chemistry-lab assistant that adds a mid-chat upgrade button. The reviewer asks for two checks first.

The first concerns thinking blocks, the reasoning returned from earlier turns. Under preserved thinking, a Claude model reads only some other models' blocks, and even a move to a more capable model can drop the reasoning. The exact pair has to be looked up. Claude Opus 5.5 reads Claude Sonnet 5.5's blocks, for instance, while Claude Fable 5.1 can't. An unreadable block is dropped without an error, so the request's success proves nothing here.

The second concerns the thinking setting in the request. If it names a thinking type that the new model doesn't accept, the Claude API returns a 400 error. The upgrade code must confirm the setting against the target model.